**I have `addTool` defined as an `anthropic.ToolParam`. What's the last step before Claude can see it in my request?**

Wrap it in the union type. The `Tools` field of `anthropic.MessageNewParams` in the Claude Go SDK takes `ToolUnionParam` values, so a bare `ToolParam` can't go in directly. For a custom tool, put a pointer to your definition in the union's `OfTool` field:

```go
tools := []anthropic.ToolUnionParam{{OfTool: &addTool}}

resp, err := client.Messages.New(context.Background(), anthropic.MessageNewParams{
    Model:     "claude-opus-5-6",
    MaxTokens: 16000,
    Messages:  messages,
    Tools:     tools,
})
```

Keep the ampersand, because `OfTool` holds a pointer. This wrapping is how a manual tool loop, where your own code executes each call, offers a tool. Anthropic-defined tools use the same union through their own `Of*` fields.